A computer science student has cloned an open-source library for the first time, hoping to fix a small bug. He has always installed dependencies with the one tool he learned in class, and he wonders whether this project expects something else.

The project is anthropic-sdk-typescript, the GitHub repository of the Anthropic SDK for TypeScript, and it uses `pnpm` (pnpm.io) as its package manager, the tool that installs a project's dependencies. The repository's CONTRIBUTING.md says that other package managers "may work but are not officially supported for development." His familiar tool might therefore get the job done, but only `pnpm` is the supported choice for working on the code. The repository's development commands are written for it: `pnpm install`, `pnpm build`, `pnpm run test`, `pnpm lint` and `pnpm fix`.